Storage that you hold yourself can be looked up through the same Claude Admin API call that lists a customer's registered buckets for Enterprise Frontier Safeguards (EFS). Where you would normally put a customer's user profile ID, supply an empty entry. That empty entry goes in the `user_profile_ids[]` filter of `GET /v1/organizations/external_storage`, the endpoint for External Storage.